A flooring installer comes back from a walkthrough with a phone full of pictures and no measurements. He asks Claude, working through the proposal-builder skill in Anthropic's Small Business plugin, to price the job from the pictures.

The skill's gotchas file, its list of costly mistakes, tells Claude not to guess an area this way. A photo with no reference object cannot establish dimensions, and a square-footage guess that is 30% low turns a profitable job into a loss the owner cannot renegotiate. Photos show make, model, condition and access, but not size. Instead of writing "Approximately 4,200 sq ft based on the photos," Claude should offer two paths:

```
Square footage not determinable from the photos — nothing in frame for scale.
Two options: give me the number, or I price it per-unit and add a line that
adjusts on field verification.
```

The installer can measure, or quote per unit with that adjusting line.